`user_requested_magic_link` and `user_attempted_magic_link_verification` are Claude Enterprise audit log events for a user requesting a magic link and attempting to verify with one. Both include `email_address`, the address the link is sent to, and `is_successful`. The phone code events are `user_sent_phone_code` and `user_verified_phone_code`, the second marking a user who verified using the sent code. Their event info has `phone_number` and `channel`, which is SMS or Call.